**Setting up one agent for a whole team**

Once a small team has chosen its collaboration space and its three to five members, it needs an agent that the group can work with together. Claude Academy's course on building effective human-agent teams calls this a multiplayer agent. Many configuration routes exist, but the ones used most often are Claude Tag and the Claude Managed Agents API.